**If I leave `ListAccountUsage` and `ListAccountCost` out of a role, are usage and cost hidden from it in the Claude Console too?**

Not if the role has `AssumeConsole`. Some Claude Console pages on Claude Platform on AWS bypass IAM action checks. On those pages, a signed-in principal sees the whole organization's usage, cost and rate limits, whatever its IAM policies allow, and this holds for both Claude Console roles, Admin and Developer. An Admin session reaches further: it can view request metadata on the **Logs** page, and it can change settings that live outside IAM, such as spend limits for the organization and for each workspace. Grant `AssumeConsole` only to principals who may see and act on the whole organization.